An engineering manager, Tomasz, wants Claude to check his team's tickets each morning. The ticket tracker is connected in the team's Slack channel, where typed requests to `@Claude` already read tickets. He wonders whether a recurring job needs its own access, and whether it matters where he sets it up.

In Claude Tag, a recurring job of this kind is a routine, meaning standing work that runs on a schedule. Location matters: a routine is set up in the channel where it should run, and it uses that channel's connections. Its permissions are the same as those of a typed request.

Tomasz should therefore send the setup message in the team channel that has the ticket tracker connection. The morning job then works with the same connections and permissions that apply when he tags Claude there by hand.